**Create Skill (Claude API, beta)**

Create Skill is an endpoint in the beta part of the Claude API reference. It is called with the HTTP method `POST` on the path `/v1/skills`, and each successful call creates a Skill from the files uploaded with the request. A Skill here is a set of files held in one top-level directory with a `SKILL.md` file at its root. The response describes the newly created Skill as a `BetaSkill` object.

```
POST /v1/skills
```